**Reply mode: the setting Terraform doesn't clear in Claude Tag**

A channel's reply mode is the single exception to how Anthropic's Terraform provider treats omitted Claude Tag settings. Each resource stands for the complete settings of one Slack channel or workspace, so anything else you leave out is cleared, and an inherited value applies in its place. For a channel, that can be the workspace's value. Reply mode stays uncleared when omitted. The Claude Tag API behind these resources is in beta for Claude Enterprise organizations only.